Code w/ Claude is Anthropic's annual developer conference. Anthropic's recap of the San Francisco 2026 edition, dated May 12, 2026, described a two-day event attended by developers, engineers, and founders. The program consisted of keynotes, breakout sessions, and workshops, held with the teams that build Claude.